**Q: Transcripts prove my new Claude API prompt rule works: the agent does what I predicted. Can I call it a cost win without rerunning the numbers?**

Rerun them. A behavior change and a cost saving are separate results. In one measured case, a 650-character directive produced exactly the predicted change in behavior and still only tied the earlier prompt on cost. The directive was sent with every request, and that per-request token mass canceled what the new behavior saved. Transcripts show the first half of the ledger only. For the second half, charge the edit for its own tokens at the real cache-adjusted price, then compare total cost per case on your eval with and without the rule.